**Q: A teammate blames thinking signatures for our new 400s. They started when we added system messages between turns. Is he right?**

Check placement first. The Claude API accepts a mid-conversation `role: "system"` message only after a user message, or after an assistant message that ends in a server-tool result. Anywhere else, such as directly after an ordinary assistant text reply, it returns a 400. That error is separate from a binding failure under preserved thinking, the check on models like Claude Fable 5.2 that matches each `thinking` block's `signature` against the earlier conversation. Move the system message so it follows a user turn; the message holding `tool_result` blocks qualifies. The rule also covers turn-scoped messages using `clear_at` (beta `mid-conversation-system-clear-at-2026-08-21`).